# Pre-launch checklist: model, platform and advisor for a multiagent Claude Managed Agents agent

Run through these checks before shipping an agent that uses multiagent orchestration, the Claude Managed Agents feature (beta, header `managed-agents-2026-04-01`) in which one agent coordinates others within a session.

**1. Confirm that the model is supported.** The list has 20 entries: `claude-fable-5-2`, `claude-mythos-5-2`, `claude-fable-5-1`, `claude-mythos-5-1`, `claude-fable-5`, `claude-mythos-5`, `claude-mythos-preview`, `claude-opus-5-6`, `claude-opus-5-5`, `claude-opus-5`, `claude-sonnet-5-6`, `claude-sonnet-5-5`, `claude-sonnet-5`, `claude-haiku-5-5`, `claude-haiku-4-5-20251001`, `claude-opus-4-8`, `claude-opus-4-7`, `claude-opus-4-6`, `claude-sonnet-4-6` and `claude-opus-4-5-20251101`.

**2. Match the `multiagent` type to the platform.** The `multiagent` block in the agent's definition has a `type`. If the deployment target is Amazon Bedrock, `coordinator` is the only value it takes, and `multiagent_20261001` is not offered.

**3. Check any plan to use an advisor.** An advisor is a model that the session's primary thread consults mid-turn, for instance to plan an approach or review work, while the agent carries out the task itself. No other thread can consult it, consultations are charged at the advisor model's rates, and Amazon Bedrock does not provide advisor models.

**4. Read the defaults.** A definition containing only `{"multiagent": {"type": "multiagent_20261001"}}` enables `subagents` (direct delegation) and `workflows` (background programs that run many agents). Each comes with `inline_agents` enabled, so the agent or a workflow may define agents of its own. Turn off whichever mechanism the agent should not have.